**My background session spawns subagents. Do their edits hit my working copy, or does each one get its own worktree automatically?**

Neither, once the session has moved into a worktree. A subagent spawned by a Claude Code background session inherits that session's working directory. After the session is in its isolated git worktree, the subagent's file edits land in that same worktree rather than in your working copy.

A separate worktree for the subagent is something you ask for. One way is to set this line in the frontmatter of the subagent's definition:

```yaml
isolation: worktree
```

The other way is to pass `isolation: "worktree"` when spawning the subagent. Either gives it a worktree of its own instead of the session's.